`fallback-credit-2026-07-01` names the beta for fallback credit, which lowers the cost of retrying a refused Claude Messages API request on another model. It has to appear twice. The original request carries it, even though you can't yet know whether a refusal will follow, and the retry that redeems the refusal's token carries it again. In the Python SDK, pass it to `client.beta.messages.create` on both calls with this argument:

```python
betas=["fallback-credit-2026-07-01"],
```